The review-contract skill in Anthropic's Legal Productivity Plugin sets out what Claude reviews in three clause categories as follows. Term and termination covers duration, renewal, termination for convenience, termination for cause and wind-down. Governing law and dispute resolution covers jurisdiction, venue and arbitration vs. litigation. Assignment covers consent requirements, change of control and exceptions.